On Amazon Bedrock the computer tool version to switch to is `computer_20251124`, while on the Claude API and on Google Cloud it is `computer_toolset_20260801`. Anthropic directs developers to these two identifiers as replacements for an older one that code written for Claude Haiku 4.5 may still contain:

```
computer_20250124
```

That older version returns a 400 error on Claude Haiku 5.5.